Gustavo, a computational chemist, has a GPU-heavy calculation to run on his university's cluster, where Slurm schedules the jobs. He also has his own batch scripts that spread bigger runs over several nodes.

With the cluster connected to Claude Science through remote control, the HTTPS connection that runs code in a sandbox, he asks Claude to submit a Slurm job. That is the route for large jobs or for GPUs on a Slurm cluster.

His multi-node runs and personal scripts need a further permission. To use several nodes or his own Slurm scripts, Gustavo allows Claude to submit the job as him. Such a job runs outside the sandbox, so the sandbox's limits on which files and sites code can reach don't cover it. He should keep that in mind when deciding which jobs to allow.